Felix manages an appliance repair shop and wants to experiment with who sees his ads. He figures he can switch it back on Friday if he dislikes the results.

The ad-manager skill in Anthropic's small-business plugin treats that assumption with caution. Its Change Playbook rates targeting changes, which alter the audience an ad reaches, as higher risk than budget changes. The effect is not obvious, and the change is not instantly reversible in practice because the audience data resets.

The difference shows in the Reversible line of the approval block, the summary Claude presents before a change. The playbook's budget example reads:

```
Reversible:  Yes, immediately
```

Its example of narrowing a campaign's geography from 50 miles to 25 miles reads:

```
Reversible:  Yes, but the audience learning restarts
```

That targeting example also warns that volume may dip for a week while the campaign re-learns.